Before recommending a new safety offering to his partners, a managing director at an advisory firm wants to know who has already tried it and how far along it is. For Anthropic's Enterprise Frontier Safeguards (EFS), which detects sophisticated misuse while staying compatible with zero data retention, Anthropic has given that history. It announced EFS in September and then developed it further with over 100 customers. That group included a quarter of the Fortune 100 and many companies in industries with strict rules on data visibility, such as healthcare, financial services and law. Bridgewater, Salesforce and Stripe were among the enterprises that evaluated EFS in private beta. Anthropic then opened EFS in public beta, so the director should describe it to his partners as a beta offering.